**Attaching a plain JSON schema to a Claude request in Rust**

Making Claude answer in JSON that matches a schema, without deriving the schema from a Rust type, means supplying the schema as plain JSON. This is a raw-schema structured output. The `serde_json` crate's `json!` macro expresses the schema in JSON syntax. The Claude Rust SDK wraps it with `JsonOutputFormat::new(...)`, and the builder call `.output_config(OutputConfig::new().format(format))` adds it to the message parameters.

```rust
use serde_json::json;

let format = JsonOutputFormat::new(json!({
    "type": "object",
    "properties": { "demo_requested": { "type": "boolean" } },
    "required": ["demo_requested"],
    "additionalProperties": false,
}));

let params = MessageCreateParams::builder()
    .model(Model::ClaudeOpus5_6)
    .max_tokens(1024)
    .messages([MessageParam::user("John wants to schedule a demo. Was a demo requested?")])
    .output_config(OutputConfig::new().format(format))
    .build();
```